"Reference on file" is one of the Flags in the portfolio-rebalance-review drift-analysis template of Anthropic's Claude for Financial Advisors plugin. It takes one of two forms, depending on whether an IPS (investment policy statement) exists:

```
- **Reference on file:** [IPS last reviewed [date] against the firm's cadence | no IPS or stated risk tolerance on file — figures above are against [the reference] only]
```

The first form dates the last IPS review; the second limits the figures to the named reference.